**Q: Can I send my reviewer straight to one specific transcript in the hill-climbing report for our Claude app? Digging through the report by hand is tedious.**

Yes, provided that `report.html` was built by the full viewer. The report builder comes in full and lite forms, and the deep link applies only to the full one:

```
report.html#tab=transcript&ex=<case_id>&cmp=<vN>&rrep=<k>
```

`ex` takes the case ID, `cmp` takes the variant (the round's version) and `rrep` takes the rep, the numbered repeat run of that case. One click opens that exact transcript. Ask the analyzer subagent to append the link to each trace it cites. Without the full viewer, use the trace file path `<vN>/traces/<case_id>_rep<k>.json`, which accompanies every citation anyway.